**Counting untagged cloud sessions can mislead**

A report that counts remote sessions with no cost code may overcount if it relies only on the Claude Compliance API's tags field. Sessions inside a project, sessions kept under a customer-managed encryption key, and sessions from a Claude Enterprise organization without tag eligibility are examples that can look exactly like a session nobody tagged. In each such case, and in the truly untagged one, the response shows an empty object:

```json
"tags": {}
```